**Making an exception inside a read-denied path (TypeScript Agent SDK)**

Sometimes a directory should be unreadable in sandbox mode except for one part of it. The TypeScript Agent SDK handles this with two lists of file path patterns. The wider path goes in `denyRead`, which denies read access, and the part to re-open goes in a second list that is `[]` by default. The two should be declared together, so a `denyRead` given in the `sandbox` option needs its exceptions in that option too. The second list is `allowRead`, a field of `SandboxFilesystemConfig`.

```typescript
options: {
  sandbox: {
    enabled: true,
    filesystem: {
      denyRead: ["/srv/data"],
      allowRead: ["/srv/data/fixtures"]
    }
  }
}
```